# Email to a new colleague: getting self-hosted Claude Managed Agents onto `runc`

Hi Daniel,

You asked what has to happen before our agents' sandboxes can run on the Kubernetes cluster with `runc`, the standard container runtime.

Access comes first. Self-hosted Claude Managed Agents is granted on request through the Anthropic account team. If you belong to a Claude Console organization that already has it, sign in at https://platform.claude.com and switch to that organization.

Next, check that we really need `runc`. Anthropic recommends a sandboxed runtime, gVisor or Kata, because those separate agents' commands from the node's kernel. `runc` is the fallback for nodes that support neither one. With it the kernel is shared, and a kernel flaw can put an agent in control of the node and every pod on it.

Three conditions must then hold. The cluster has to be outside Google Kubernetes Engine (GKE) and, apart from the sandboxed runtime, meet the requirements for other clusters. The sandbox nodes must run nothing else. The `platform` in our sandbox values file, `cma-values.yaml`, must be `eks`, `aks`, or `generic`.

Since ours is a first install, follow the stack install until you've saved `cma-values.yaml`, and stop short of the last `helm install`. From there the order is:

1. Put the label and the taint on the sandbox nodes.
2. Apply the `runc` RuntimeClass, which selects the runtime and nodes for sandbox pods.
3. Add the `runtimeClass` values to `cma-values.yaml`.
4. Install the sandbox chart. On an existing install, this step is an upgrade instead.

Send me the values file before you run step 4.